`apply-seccomp`, the binary that applies the seccomp filter in Anthropic Sandbox Runtime (srt) on Linux, runs as the inner PID 1 of a nested namespace that it creates for the user command. As PID 1 it sets `PR_SET_DUMPABLE=0`, which means it is not ptraceable. It also has a defined response to failure: if the nested namespace cannot be created, `apply-seccomp` aborts instead of running without isolation.